**Dropping one field makes a Go script pass, for now**

A job-board startup's Go code registers an `mcp_oauth` vault credential from a `limited` cloud sandbox in Claude Managed Agents (beta, header `managed-agents-2026-04-01`). It gets 403. An engineer removes the `Refresh` block, the call succeeds, and he proposes keeping that version.

The field explains the difference, but only in timing. Any create or update of an `mcp_oauth` credential that includes `refresh` (`Refresh` in Go and C#) already returns 403 from the sandbox with a key from any organization. Without that block, creating the credential or updating its `auth` (`Auth` in Go and C#) is also due to return 403: in stages from December 14, 2026 for another organization's key, and from a later date for a key from the session's organization.

He should move the registration out of the sandbox, where it can keep its `Refresh` block.